**File and folder names in a scheduled task prompt**

A scheduled task prompt describes the job Claude runs on a regular schedule, and it can point to specific files. Every folder and file it names must be one Claude can open through your connectors, the links that give Claude access to tools such as Google Drive. An example readout prompt refers to metric-definitions.md in the Marketing folder in Drive. When adapting it, change those names to your own folder and file.